`com.anthropic:anthropic-java` is the dependency coordinate of the Anthropic Java SDK, the library for calling the Claude API from Java. In a Gradle project, declaring it as an `implementation` dependency installs the SDK. The line below pulls in version 3.27.0, with `com.anthropic` as the group and `anthropic-java` as the artifact name:

```kotlin
implementation("com.anthropic:anthropic-java:3.27.0")
```